`evaluated_permission` is the tool-use event field that confirmation logic in Claude Managed Agents should be gated on. Checking for `'ask'` covers both `always_ask` calls and `auto` calls where the server reached no determination, so it is the right test rather than the permission policy you configured. Within a TypeScript stream loop:

```ts
if (event.type === 'agent.tool_use' && event.evaluated_permission === 'ask') {
  // reply with user.tool_confirmation
}
```

The same check applies to `agent.mcp_tool_use` and `agent.custom_tool_use`.